`ZOOM_VIDEO_SDK_KEY` is a required environment variable for an iOS integration with the Zoom Video SDK. The Video SDK iOS reference in the Zoom plugin, a partner-built Claude plugin in Anthropic's knowledge-work-plugins repository, gives its use as "Video SDK app credential pair". Its value is found in Zoom Marketplace -> Video SDK app -> App Credentials. The reference points to that same location for `ZOOM_VIDEO_SDK_SECRET`, the secret that is required on the server only.